Sprint planning at a bike-share operator stalls on one card: "Give Claude's safety data a home in our Amazon S3." Nobody knows how to split it into tasks.

This is customer-owned storage, part of Enterprise Frontier Safeguards (in beta), which keeps a workspace's Sealed Safety Data in your own bucket. The Claude Console route on Amazon S3 breaks into four tasks, in this order:

1. Change the cloud organization's policies so that select external accounts are allowed access.
2. Create the bucket along with its encryption key.
3. Create the roles through which Anthropic gets access to that bucket.
4. Connect the bucket in the Claude Console and test the setup.

The first three happen on the cloud side, and the last one happens in the Console. After the test passes, the team can add a final card for using the bucket in a workspace.